**Who picks the organization that gets charged in Claude's Linked billing, our app or the customer? I'm writing the help text for our settings screen.**

The customer does. Linked billing, part of the Claude Platform OAuth beta, lets your product bill Claude API requests to a customer's Claude organization. After your back end redirects the browser to the approval page at `auth.claude.com`, the person signs in to Claude if they aren't signed in already, selects the organization to link, and approves. Whichever organization they select is the one that pays.

One detail belongs in your help text: the approval page lists only the organizations of the Claude account that is signed in. A person who has more than one Claude account should sign in with the one that has the organization they want billed.